Requests to Claude Managed Agents endpoints need a beta header, because the product (Anthropic's managed harness for autonomous agents) is in beta. The value is `managed-agents-2026-04-01`. The SDK and the `ant` CLI add it automatically, while a raw HTTP request has to include it:

```
anthropic-beta: managed-agents-2026-04-01
```

If the documentation for a particular feature gives different header instructions, those instructions take precedence.